Moving binder design work from one GPU machine to a Kubernetes or Slurm cluster has three prerequisites. The single-machine route, Route A, should already have been completed once. Claude Code needs to be started somewhere that can submit jobs: a place where `kubectl` works with a context for the cluster, or a login node where `sbatch` works. The image or environment that `cluster/README.md` describes must also be ready. With these met, the GPU steps run as batch jobs, an arrangement that the Binder Gauntlet guide in anthropics/life-sciences names Route B.